Although triggering a Claude Code routine over HTTP goes through an experimental API, a caller does not have to opt in with a beta header. An integration that sends one is accepted, and so is an integration that sends none. The header in question, for the routine fire endpoint of Claude Code on the web, is `anthropic-beta` with the value `experimental-cc-routine-2026-04-01`.